Yuki inherited a Claude Code plugin and edited the `db` entry in its `.mcp.json`, but the plugin keeps launching a different script. A second definition of `db` turns out to be in `.claude-plugin/plugin.json`, the plugin manifest.

A plugin can declare MCP servers, which give Claude tools from external systems, in both places. The manifest's `mcpServers` key takes an inline server map, a path to a JSON file, or an array of those. The one Yuki found is an inline map:

```json
{
  "name": "my-plugin",
  "mcpServers": {
    "db": {
      "command": "node",
      "args": ["${CLAUDE_PLUGIN_ROOT}/server.js"]
    }
  }
}
```

When a manifest server has the same name as one in `.mcp.json`, the manifest server replaces it. That is why her edits had no effect. She can change the manifest entry, or remove it so the `.mcp.json` definition is no longer replaced.